**What happens to a patch after it is measured**

A patch meant to stop Claude API request code from rewriting history (which invalidates `thinking` blocks on preserved-thinking models such as Claude Mythos 5.2) can end three ways. When `prefix_diff.py` output looks the same afterwards, the cause was misdiagnosed or the replayed conversations skipped that code path, and a skipped path calls for more conversations instead of a broader claim. When the edit disappears but the quality eval shifts, the patch is recorded and undone, with safety-motivated changes exempt from the undo. Otherwise the patch stays, its attribution line having gone to MATCH.